**What does the Chatbase plugin in the Claude marketplace actually do?**

It is the official Chatbase customer support MCP server and Claude connector. MCP server here means a service that exposes a set of tools Claude can call, and this one connects Claude to your Chatbase workspace, where your AI support chatbot and help desk live. Once connected, Claude can work help desk tickets, fix wrong answers the chatbot gives, update its knowledge, and review conversations, leads and calls. The marketplace entry describes it as the official MCP server for your AI customer support chatbot and help desk.